Analysis work in the commerce-agents merchant agent (GitHub repository anthropics/commerce-agents) can go to a delegate that has no staging tool. What it produces is stored in `seen_analyses` and shown on a metrics card of its own. Its tools are the `ANALYSIS_READ_TOOLS`, one for progress and one for submitting. A backend that implements `MerchantBackend.execute_analysis_query` adds a query tool, in which case `analysis_sql_only` omits the per-series reads. `build_analysis_delegate` constructs this `DelegateExtension`, named `run_analysis`, which is registered only when the default-off setting `enable_analysis` is turned on.